**Two weeks in shadow: a review, not a promotion**

Reaching the two-week mark forces a review and promotes nothing by itself; what ends the trial is evidence that clears the bar. Until then, Claude's diagnoses stay in shadow, going to a review channel while people run incidents the way they did before. Whether to enable paging is settled later, through a separate go/no-go decision. These conditions govern the alert-watch routine that a team installs with the On-Call Kit, Anthropic's repository anthropics/oncall-kit.